**A waiting agent resumes although the developer sent nothing**

A subagent sends its reply, the primary thread sends a follow-up, or a notice reports that a workflow run has ended. Any of these can wake a waiting agent with no input from your code. Claude Managed Agents counts all three as messages from inside the session. With async tools (beta), an arriving message ends the agent's wait whether it originates there or with the developer.